The designer on Marcus's team has delivered a fully branded meeting screen for their real-estate app, and the product manager wants it built in the first sprint. Marcus has not yet gotten an Android device into a single Zoom meeting, and he wonders whether to begin with the branded screen anyway.

The zoom-meeting-sdk-android skill in the partner-built Zoom plugin (anthropics/knowledge-work-plugins) advises the opposite order. Its routing notes say to use the default UI, the Zoom Meeting SDK's own interface, "first for first successful join/start validation." Custom UI, the interface the team builds itself, comes later, "once auth, meeting state transitions, and permissions are stable."

For Marcus that gives two stages. He first confirms that the app can join or start a meeting with the default UI. He takes up the designer's screen only when all three conditions hold: authentication, meeting state transitions and permissions are each stable.